**`verifyWebhookSignature`**

`verifyWebhookSignature` is the function that checks incoming Zoom webhooks in the meeting-events example of the partner-built Zoom plugin (anthropics/knowledge-work-plugins). It reads the `x-zm-signature` and `x-zm-request-timestamp` headers, builds a `v0:`-prefixed string from the timestamp and JSON body, computes its HMAC-SHA256 hex digest with the webhook secret, adds the prefix `v0=`, and compares the result with the signature header.

```javascript
function verifyWebhookSignature(req, webhookSecret) {
  const signature = req.headers['x-zm-signature'];
  const timestamp = req.headers['x-zm-request-timestamp'];
  const payload = `v0:${timestamp}:${JSON.stringify(req.body)}`;

  const expectedSignature = `v0=${crypto
    .createHmac('sha256', webhookSecret)
    .update(payload)
    .digest('hex')}`;

  return signature === expectedSignature;
}
```